**Q: Be honest, did Claude just write the whole AI Fluency course? And do they admit it anywhere?**

Claude helped, humans decided, and the course discloses this. "AI Fluency: Framework and foundations" on Claude Academy includes an AI diligence statement describing extensive collaboration with Claude 3.7. According to it, Claude 3.7 assisted one or more of the human authors with structural development, resource and exercise design, and content drafting, critiquing, editing and rewriting. All AI-generated and co-created content went through validation, editing, and curation by the human authors. They made all final decisions about content and approach, and they maintain responsibility for the content.